**Q: A colleague suggested "hedging" our slow Claude API requests. What does that mean, and is it safe everywhere?**

A hedged request is a second attempt started at a deadline. If the first attempt hasn't finished by then, your code launches another and keeps whichever finishes first. It is a way to bound the slowest tasks.

It isn't safe everywhere. Use hedging only for operations that are safe to run twice, because both attempts can do their work. A task that only reads input and returns text is a candidate. An agent task whose tools send a message or place an order could do so twice, so leave it unhedged unless repeating the action is harmless. Each task that reaches the deadline also pays for the second attempt.